**My fix for Claude Code Base Action is ready. What steps do the maintainers expect for a pull request?**

The contributing guide for Claude Code Base Action lays out six steps. Create a new branch from `main`, then make your changes and commit them. Run the tests, the type check and the formatting check. Push the branch and open a pull request, make sure all CI checks pass, and finally request review from maintainers. With the guide's example branch name and commit message, the commands look like this:

```bash
git checkout -b feature/your-feature-name
git add .
git commit -m "feat: add new feature"
bun test
bun run typecheck
bun run format:check
git push origin feature/your-feature-name
```